Suppose the `docker-compose.yaml` of a Claude Enterprise MCP tunnel sets `ports`. That alone forces the standard deploy, which leaves a gap in service. The same happens if the file has `name`, `networks`, `container_name` or a named volume, or if it lists a service beyond `setup`, `mcp-proxy` and `tunnel-client`. Two more cases lie outside the file: a tunnel that is not below its tunnel client limit, and MCP servers that use the first Compose project's Docker network. Only an install that is clear on every point qualifies for the no-gap method, which starts a second Compose project before stopping the first.